**Q: Log-triage agent, Claude API. Each tool call returns a wall of log lines that matter for a step or two, then just sit there. Fix?**

Turn to context editing and its tool result clearing strategy, which clears old tool results in agentic workflows like yours. Previous turns are otherwise preserved completely as a conversation advances, so those log dumps keep counting toward the context window. Removing them helps beyond saving space: accuracy and recall degrade as the token count grows, an effect called context rot. Context editing is meant for specialized needs such as this one. The broader option is server-side compaction, which summarizes earlier conversation and is in beta for Claude 4.6 and later models and Claude Mythos Preview.